# Code review: an MCP gateway that accepts agent identity tokens

The pseudocode below handles tool calls at an MCP gateway that receives agent identity tokens, the short-lived JWTs that a self-hosted Claude Managed Agents server signs to name an agent. The deployment uses single sign-on. Signature, issuer, audience, time and token-type checks have already passed when this logic runs.

```text
1  if claims.jti was seen before:
2      refuse
3  if tool is limited to certain callers:
4      if claims has actor_sub and actor_sub is not on the tool's list:
5          refuse
6      log "approved by " + actor_sub
7  call the tool, forwarding the incoming token
```

**Lines 1–2: remove this check.** One listing or call can span several requests that share a token. Refusing a repeated `jti` rejects valid traffic.

**Missing check: `agent_id`.** Nothing here looks at which agent is calling. Any agent's author can request a token for this gateway's audience, so require a rule that allows the `agent_id` claim, the agent's ID in the API. Add separate rules for subagent IDs.

**Line 4: the absent claim slips through.** `actor_sub` isn't always present. Tool listings, subagent calls and all tokens of a session created by the server API key are among those that can lack it. Since this rule depends on the caller, refuse a tool call that arrives without `actor_sub`.

**Line 6: the log message is wrong.** Under single sign-on, `actor_sub` and `actor_iss` name the caller that created the session. They record no approval, because the model chooses each call. Log "session created by" instead.

**Line 7: don't forward the token.** The gateway should call each tool with the gateway's own credential, and the agent's token should never be passed on.